**Glossary: kinds of Bundle and how Claude Tag read-only mode treats them**

These entries describe manual changes in claude.ai and Slack while read-only mode is on. The mode comes with the Claude Tag API, a beta feature limited to Claude Enterprise organizations.

**Bundle.** A package of access for Claude that is attached to places such as Slack channels and workspaces. Read-only mode doesn't fully lock that access, and the rules depend on the kind of Bundle.

**Channel's own Bundle.** The Bundle that belongs to a particular channel. Its contents are open to people who can edit the channel, in addition to the roles that can edit Bundles generally. Attaching, detaching, and deleting it are allowed wherever it is attached.

**On-call Bundle.** It shares that freedom of placement: attach, detach, and delete all succeed in any place it is attached. Its status is what the mode freezes. Making a normal Bundle the on-call Bundle is refused, and so is the reverse conversion.

**Every other Bundle.** For a Bundle that is neither of the two above, the result depends on location.

| Action | Where | Result |
| --- | --- | --- |
| Attach or detach | Channel, group direct message, or workspace | Refused |
| Delete | While attached to any of those three | Refused |
| Attach or detach | Anywhere else, such as the Slack defaults | Allowed |

**Slack defaults.** Claude Tag's **Slack** page in claude.ai.

**Channel rule.** A rule that applies one Bundle in many channels at once. Read-only mode doesn't cover channel rules. A person who would be refused when attaching an ordinary Bundle directly to a channel can still give Claude that Bundle's access there by setting a rule.